Which organizations fall under a parent organization, and who currently belongs to one of them? Anthropic's Compliance API answers these two questions with separate calls. The organizations under the parent come from the `organizations` path. An organization's current user members come from the `users` sub-path, once `{org_uuid}` is replaced with the identifier of that organization:

```http
# organizations under the parent organization
GET /v1/compliance/organizations

# current user members of one organization
GET /v1/compliance/organizations/{org_uuid}/users
```